**One webhook for two ways of starting RTMS**

Whether a Zoom meeting's Real-Time Media Streams (RTMS) are started by a REST API call or by a person, the bot is notified by the same event, according to the RTMS bot example in the partner-built Zoom plugin for Claude. The in-meeting route belongs to the host, who opens **Apps**, picks the RTMS app and presses **Start RTMS**. The programmatic route is a POST to `https://api.zoom.us/v2/meetings/{meetingId}/rtms`. Either one results in the webhook named `meeting.rtms_started`.